`start_block_index` and `end_block_index` are fields of a `search_result_location` citation, the object the Claude Messages API attaches to response text that draws on a `search_result` block with citations enabled. When that search result holds multiple text blocks in its `content` array, the two indices mark which of the blocks the citation covers. The companion field `cited_text` holds exactly the text of those blocks, joined together, and nothing from the other blocks.